**Splitting the work when one request contains many history edits**

Claude API integrations that have accumulated features over time usually change earlier history in more than one place on the same request. On preserved-thinking models such as Claude Mythos 5.2, any of those changes invalidates the `thinking` blocks that follow it. The diagnosed break pattern is the wrong unit for planning repairs in this situation. Plan instead around each individual edit, which traces to a single site in the code. `prefix_diff.py` prints these edits one per line, and each printed entry is called an attribution line.